In Claude for Teachers, Anthropic's free offering for US K-12 educators, a teacher asks Claude for a lesson or quiz and, according to Anthropic, Claude drafts it in minutes. The teacher then reviews the draft, adjusts it and decides what is right for the class. Anthropic presents this arrangement as a way for teachers to get back time to teach.